# Code review: a Python Claude Agent SDK script

**Goal stated by the author:** run a coding agent with Claude Code's prompt, the repository's CLAUDE.md conventions, and one extra rule about docstrings, then print what Claude says.

**Comment 1, on the prompt.** The first draft passed the docstring rule as a plain custom string, and the SDK sends only what you provide in that case. Use the `claude_code` preset, the system prompt of the Claude Code CLI, and put the rule in its `append` key. That adds the instruction and preserves all built-in functionality. TypeScript has the same shape: `systemPrompt: { type: "preset", preset: "claude_code", append: "..." }`.

**Comment 2, on project conventions.** Pair the preset with `setting_sources=["project"]` so Claude has the coding-agent prompt and the project-level CLAUDE.md together.

**Comment 3, on printing.** The draft printed every message. A `query()` stream mixes several kinds: a system init message, assistant messages, user messages holding tool results, and a closing result message with the session outcome. Filter with `isinstance(message, AssistantMessage)` and print `message.content`. Anyone porting this to TypeScript should test `message.type === "assistant"` and read `message.message.content`.

**Approved version:**

```python
import asyncio

from claude_agent_sdk import query, ClaudeAgentOptions, AssistantMessage


async def main():
    async for message in query(
        prompt="Help me write a Python function to calculate fibonacci numbers",
        options=ClaudeAgentOptions(
            system_prompt={
                "type": "preset",
                "preset": "claude_code",
                "append": "Always include detailed docstrings and type hints in Python code.",
            },
            setting_sources=["project"],
        ),
    ):
        if isinstance(message, AssistantMessage):
            print(message.content)


asyncio.run(main())
```